Organization policy for Claude Code that is installed by a dev container's Dockerfile lives in the repository, so every person with write access can edit or remove the step that applies it. An administrator who wants the policy kept away from the repository can deliver it from the claude.ai admin console instead. Claude Code calls this delivery path server-managed settings, and it carries managed policy without a file checked in next to the dev container configuration.